The IP allowlist endpoints of the Claude Admin API, a beta feature, let an organization's own systems read its IP allowlist and replace it. While the allowlist is on, requests from addresses that are not on the list are blocked. A network management system can call the endpoints to add an address, such as the new one an office gets after a move, to remove ranges that are no longer used, or simply to read the list for an audit.